Renee runs a small catering business and spends most afternoons driving between venues. She often leaves an agent working on supplier orders, and when it needs a decision from her, she cannot stop to type a reply. She wants it to ring her so she can simply say the answer out loud.

CallMeMCP Phone, a plugin listed in the Claude marketplace, addresses this. According to its listing, "Your agent calls or texts your phone (iPhone or Android) and gets your spoken answer back as text." The agent reaches her by call or by text message, she speaks her reply, and the agent receives those words in written form. Both iPhone and Android phones are named as supported. To use it, she adds the plugin to Claude and gets the /call-me app from callmemcp.com, which the plugin needs.